A consulting firm's project coordinator sorts Claude conversations by labels for a weekly report. This week several conversations dropped out of the report, and she suspects that someone changed or cleared their labels.

To check, she can have the Claude Compliance API activity feed queried for tag changes:

```
GET /v1/compliance/activities?activity_types[]=claude_chat_tags_updated
```

A `claude_chat_tags_updated` activity records that the tags on a chat changed, and `claude_chat_id` identifies the chat. Two optional arrays split the change. `set_claude_project_tag_key_ids` lists the tagged IDs of tag keys whose value was set or changed. `removed_claude_project_tag_key_ids` lists the tagged IDs of tag keys whose value was removed from the chat. Both arrays hold IDs of tag keys, not the tag values. For a label that vanished, the removed list is where to look, and `actor` shows who made the change.